Kuliko AI is a Claude marketplace plugin whose listing says it serves learners who are preparing for something specific. Kuliko names four occasions: exams, interviews, presentations and certifications. The listing also says the amount of material can be small or large, since the product is meant for someone reviewing a single chapter as well as someone mastering an entire course.